**Q: In what sequence does the rubric for Anthropic's prior-auth skill have Claude check a request?**

The `references/rubric.md` file of the Prior Authorization Review Skill (anthropics/healthcare on GitHub) sets a fixed three-step order under the heading "How to Apply These Rules". The outcomes below are those of Lenient Mode, the default policy.

1. Check provider verification. An unverified provider leads to PENDING and a request for credentialing documents.
2. Check code validation. Any invalid CPT/HCPCS or ICD-10 code leads to PENDING and a request for corrected codes.
3. Evaluate medical necessity criteria. If all required criteria are MET, the result is APPROVE. If any are NOT_MET or INSUFFICIENT, or the case is unclear, the result is PENDING.